Three configurations currently keep a Claude Enterprise organization from using chat and Cowork as one combined experience: zero data retention (ZDR), the HIPAA-ready configuration, and customer-managed encryption keys (CMEK). Support for them isn't available yet. For existing Enterprise organizations, the feature starts out off and switches to on by default on November 16, 2026. Admins looking for it in settings will find the new unified Claude experience under the label Chat and Cowork unified.